Running several SPIRE trust domains means running several sets of signing keys and several OIDC Discovery Providers, one per domain. For Claude API access through Workload Identity Federation, that calls for a distinct registration with Anthropic for each domain. A rule matching `spiffe://prod.example.com/ns/inference/sa/worker`, for example, belongs to the registration for `prod.example.com`. That per-domain registration is the federation issuer.